Each month an office manager at a moving company assembles fleet figures for the owners, mostly from reports, spreadsheets and dashboards. The fleet is tracked in MyGeotab, and she wonders whether a Claude plugin has anything aimed at that part of her work.

MyGeotab MCP, a plugin in the Claude marketplace that brings live MyGeotab data into Claude, says in its listing that users can generate reports without leaving the conversation. Of its 24 tools, these have names that refer to reports and dashboards:

- `GetReportData`
- `GetReportSchedules`
- `GetReportStorageFile`
- `GetReportStorageFileFromCloud`
- `GetReportTemplateWithoutDetails`
- `GetExcel`
- `GetDashBoard`
- `GetDashboardJson`

The capitalization differs between the last two: `GetDashBoard` has a capital B, while `GetDashboardJson` has a lowercase b.